**I think I left Claude for Government signed in on a computer in another building. Do I need to walk back there to log out?**

You can sign it out from where you are. In a browser, open your agency's Claude for Government address followed by `/gateway`, sign in, and go to the **Sessions** tab of the Account portal, which holds your own account pages. That tab lists every browser and Claude application where you are currently signed in. Find the row for the other computer's session and select **Sign out** on that row. Any listed session can be signed out remotely this way. The **Sign out** button in the page footer is different, because it ends the session you are using right now.